**What the paired-prompt evaluation checks**

Anthropic's paired-prompt evaluation tests Claude for political bias by asking about the same political topic from two perspectives and then comparing the two responses. They are checked across several criteria, including whether both get the same depth and effort. One example of such a check is whether Claude refused one prompt but helped with the other. The evaluation runs across thousands of prompts covering hundreds of topics.